**Q: I've got a pile of prompts that I wrote for another company's model. Am I right that Anthropic has a tool meant for reworking prompts like these for Claude?**

Yes. The tool is the prompt improver in the Anthropic Console, which Anthropic introduced on October 14, 2024. A developer supplies an existing prompt, and Claude refines it automatically using advanced prompt engineering techniques. Anthropic names your situation as one of two that the prompt improver is ideal for: adapting prompts that were originally written for other AI models. The second is optimizing hand-written prompts. In either case the starting point is a prompt that already exists, which Claude then strengthens.